# Cutting the text a Claude agent writes: asking versus enforcing

Claude writes output tokens one at a time, so each token it skips shortens time to last token (TTLT), the wait for the complete response. On the Claude API you can trim output by asking for less in the prompt or by enforcing a shape with structured outputs.

**Asking.** A tool-using agent can be told not to narrate between tool calls. The Claude Cookbook's latency eval, published November 2, 2026, added this to its desk agent's system prompt:

```
Write no text outside your tool calls: no plans, notes, summaries or explanations. Nobody reads that text, and the customer waits while you write it. Fill in the recorder call's arguments exactly as the manual asks.
```

On Opus 5.5 at medium effort, median (p50) latency moved from 6.2s to 6.0s and 90th-percentile (p90) latency from 11.8s to 12.0s. Neither shift was significant, because Opus 5.5 wrote the same amount on its way to the answer with or without the instruction. Accuracy rose by a significant 1.2 points, possibly because of the final sentence about the recorder's arguments rather than the ban on commentary.

The instruction still deserves a trial when nobody reads the text between tool calls. Measure accuracy on every model you plan to run, since commentary can help keep a model on track during long-horizon tasks.

**Enforcing.** Structured outputs constrain the reply to a JSON schema sent in `output_config.format`. The response contains only the JSON, which removes both the preamble and any retry for unparseable output. A schema is the right choice when free text would arrive with a preamble or need parsing. The Cookbook's desk agent would have gained nothing from one, because it already answered through a custom tool that constrained its output.